Step 5 ("Concatenate Final Protocol") of the clinical-trial-protocol skill in Anthropic's anthropics/healthcare repository lists five required files, all in the `waypoints/` directory where the skill keeps its working files:

- `waypoints/intervention_metadata.json`
- `waypoints/02_protocol_metadata.json`, which must show `step_4_status: "completed"`
- `waypoints/02_protocol_foundation.md`
- `waypoints/03_protocol_intervention.md`
- `waypoints/04_protocol_operations.md`

The two JSON files hold metadata, and the three markdown files hold the protocol sections that Step 5 joins together.